A portfolio company's IT director is asked by the fund whether automated invoice handling could be tried within a month. He replies, "First we'd need to move everyone onto the new accounting system." The fund's associate wonders whether the idea still belongs among the fast results.

It doesn't, by the test in the `ai-readiness` skill, which is part of the private-equity plugin in Anthropic's anthropics/financial-services repository. One of the skill's three gate questions asks whether a use case can be piloted in 30 days, with one team, one workflow and off-the-shelf tooling. If the answer starts with "first we'd need to...", the use case is not a quick win. Since any no on a gate question means "Wait" rather than "Go", the associate records a Wait and notes the system move as what unblocks it.